HTTPS is the recommended scheme for elicitation URLs in the Model Context Protocol (MCP). Elicitation lets a server request information from a user through the client, and its URL mode directs the user to an external URL. The 2026-07-28 specification states that servers requesting elicitation SHOULD use HTTPS URLs for non-development environments. The keyword is SHOULD, which makes this a recommendation rather than a MUST, and development environments fall outside its stated scope.